**Q: New here. Every Managed Agents snippet I see in Python has `anthropic.Anthropic()` with empty parentheses. How does it know who I am?**

With no arguments, the Anthropic Python SDK client resolves credentials from your environment. It can use any of three things: the `ANTHROPIC_API_KEY` environment variable, the `ANTHROPIC_AUTH_TOKEN` environment variable, or a profile created by running the CLI command `ant auth login`.

```python
import anthropic

client = anthropic.Anthropic()
```

For local development this empty form is the preferred one. Set one of the two variables, or log in with `ant auth login`, and leave the key out of your code. The resulting client is the one you then use for calls such as `client.beta.agents.create`.